**For quick classification calls I'd like Claude Fable 5 to skip thinking. Is there an off switch, or a model that differs?**

Claude Fable 5 has adaptive thinking always on, and so do Claude Fable 5.2, Claude Opus 5.6 and Claude Sonnet 5.6. Adaptive thinking means that the model decides how much to think, and you steer that decision with the effort parameter, which defaults to `high` on Claude Fable 5 on the Claude API.

Claude Haiku 5.5 is the one of these five whose thinking is listed as adaptive without the "always on" label. Adaptive thinking is distinct from extended thinking, the manual `budget_tokens` mode found on earlier models.